Delete project in the Compliance API (Claude Enterprise only) should follow an export when the target is in the new projects experience, where a project is one ongoing conversation coordinated by Claude. Export whatever must be kept from three places: the project's sessions, its attachments, and its owner's chats. To find the chats, call List chats with the owner's ID in `user_ids[]` and no `project_ids[]`. The session list can leave out some older sessions, and the delete can still remove them.